`GET /v1/skills/{id}/versions/{version}` is the Get Version operation of the Claude Platform Skills API. It retrieves one specific version of a skill. Two path segments must be filled in: `{id}` with the skill's ID and `{version}` with the version wanted.

```
GET /v1/skills/{id}/versions/{version}
```

The `DELETE` method on this path deletes that version. Without the final segment, the `GET` request lists the skill's versions.